Suppose a chat tool lets a user correct a message from several turns back, then replays the conversation together with the model's earlier thinking blocks. On Claude Haiku 5.5, that edit invalidates the replayed blocks. Code built for Claude Haiku 4.5 that changes earlier turns can therefore break after the upgrade. The name for this behavior on Claude Haiku 5.5 is preserved thinking.